**Q: Quick check on Managed Agents delta types: it's only messages and thinking, two values total?**

That's correct. In the beta Managed Agents Sessions API on the Claude platform, `BetaManagedAgentsDeltaType` takes one of two string values, `"agent.message"` or `"agent.thinking"`.

```
BetaManagedAgentsDeltaType = "agent.message" or "agent.thinking"
```

Keep these values apart from `"content_delta"`, which looks related but belongs to a different definition. That string is the `type` of a `BetaManagedAgentsDeltaContent` object, the fragment that carries a partial text block, and it is not one of the two values of `BetaManagedAgentsDeltaType`.